A Claude Platform organization webhook endpoint (beta) might stop receiving events of every type, including the `external_key.failed` notice that would explain why. One cause is a failed customer-managed encryption key that protects the endpoint's own name, description, or signing secret. Events can be missed for as long as the key stays broken. The key with this reach is the encryption key of your organization's default workspace.